**Upgrading from Claude Opus 4.8 to Claude Opus 5 by swapping only the model ID in our PHP app. Does leaving out `thinking:` mean the same thing on both?**

No, the meaning flips. On Claude Opus 4.8 and Opus 4.7, a request without `thinking:` does no extended thinking. On Claude Opus 5, thinking is on by default: omitting the argument in the Anthropic PHP SDK runs adaptive thinking, the mode where Claude decides when and how much to think. It is equivalent to writing:

```php
thinking: ['type' => 'adaptive'],
```

Check your response handling after the swap, since `ThinkingBlock` objects precede the `TextBlock` in `$message->content`. To get no thinking on Claude Opus 5, send `['type' => 'disabled']`, which is accepted only at effort `high` or lower.